An online bookstore's Ruby application already sends messages to Claude to draft reading lists. Now the owner wants hosted agents and some administrative automation too, and the developer assumes that means hunting for two more packages.

The client SDK he has is the place to look first. Anthropic's client SDKs are general-purpose Messages API clients, and they also cover Claude Managed Agents, which runs agents in Anthropic's managed infrastructure, and most of the Admin API. The word "most" matters. Admin API coverage is not complete, so he should confirm that a given administrative operation is available in the SDK before planning around it.

The same scope applies across the SDK family: Python, TypeScript, C#, Go, Java, PHP, Ruby and Rust. If the bookstore later adds a Rust service, that SDK is in beta.